**Q: I want to paste a Claude Managed Agents conversation into a chat with a colleague. How do I get readable lines out of the `ant` CLI, and is there a catch?**

Three additions to the events list command produce plain text:

```bash
ant beta:sessions:events list \
  --session-id session_01JZCh78XvmxJjiXVy3oSi7K \
  --type user.message --type agent.message \
  --transform 'content.0.text' --raw-output --format auto
```

`--transform 'content.0.text'` selects the message text, `--raw-output` drops the quotes, and `--format auto` overrides the interactive explorer that list commands open by default in a terminal. The catch is in the transform: it picks the text of each message's first block only, so any later blocks of a message won't be shown.